# Worked example: a weekly Cowork cost and speed report

An admin on a Team plan exports Cowork events through OpenTelemetry (OTel) to a backend that other services also write to. The goal is a report on who drives estimated cost and where tasks slow down.

**Isolate Cowork.** Every Cowork event carries resource attributes, which describe the software and machine that produced it. A Cowork event might include these values:

```text
service.name = cowork
host.arch    = arm64
os.type      = darwin
```

Filtering on `service.name` equal to `cowork` removes the other services. The `service.version` attribute holds the Claude app version.

**Add up cost.** The admin selects `api_request` events, which are logged for each API request to Claude, and sums `cost_usd` grouped by `user.account_uuid`. If one user's three requests show 0.10, 0.25, and 0.15, that user's line reads 0.50 USD. Grouping by `user.account_uuid` or `organization.id` produces per-user or per-team breakdowns. The admin labels the column "estimated", since cost values from events are approximations, and points readers to the billing dashboard for official billing data.

**Find the slow step.** Bottlenecks show up in two measurements: API request durations and tool execution times. The `duration_ms` attribute on `api_request` events gives the first in milliseconds, and tool result events supply the second.

**Slice by machine.** To see whether slowness clusters anywhere, the admin groups the timings by `service.version`, `host.arch` (host architecture), `os.type` (operating system type), and `os.version` (the operating system version string). The `process.owner` attribute, the operating-system login name, is also available on every event.